An indie bookshop's developer wants an agent that prepares reading-group packets: author background, critical reception, historical context and similar titles. She has a list of possible helper roles and can't decide which to build first.

Multiagent sessions in Claude Managed Agents (beta) are built up in a set order. A coordinator agent delegates to the agents in its roster, and the first roster holds only `{"type": "self"}`, so the coordinator hands self-contained sub-tasks to copies of itself and merges their reports.

The second step adds a separate agent on a cheaper model, Claude Haiku 5.5 or Claude Sonnet 5.6, to take over the reading-heavy work. In the Python SDK, the roster changes like this, where `worker` is the newly created agent:

```python
# Step 1
"subagents": {"type": "enabled", "predefined_agents": [{"type": "self"}]}
# Step 2
"subagents": {"type": "enabled", "predefined_agents": [worker.id, {"type": "self"}]}
```

Both forms sit inside the coordinator's `multiagent` block.